Picture a computer use conversation of 40 turns from which the application deletes the screenshot returned in turn 5. If the Claude model has preserved thinking, all the thinking blocks that follow that screenshot are now invalid, and resending them to the Claude API risks a 400 error. They have to be dropped along with the image. Claude then works with that reasoning missing and may produce more output tokens as a result. This chain of effects is why pruning on such models is a fallback for when on-demand compaction, a beta feature, is unavailable.